An organization that wants Claude's prompts and responses to go through its own cloud provider can point the Claude desktop app at Amazon Bedrock, Microsoft Foundry, Google Cloud's Agent Platform (previously called Vertex AI), or an LLM gateway that it runs. Every model inference request from the app is then routed through that configured provider. This differs from Claude Enterprise, in which model hosting and storage of conversation history are handled by Anthropic. The arrangement is Claude Desktop on a third-party provider, shortened to Claude Desktop on 3P.